**Long documents plus streamed tool calls: still inside HIPAA readiness, or do I need to cap context size?**

No cap is needed for eligibility reasons. On the Claude API's `/v1/messages` endpoint, the 1M token context window is HIPAA eligible, and so is fine-grained tool streaming. An organization with HIPAA readiness, Anthropic's arrangement for handling protected health information (PHI), can use both within that arrangement. Both features are also eligible for zero data retention, under Legacy ZDR and under Enterprise Frontier Safeguards (EFS ZDR, in beta).

Check the rest of the request separately, since other Messages API features carry their own ratings. Context editing through `context_management`, for example, is ZDR eligible but not HIPAA eligible, even when it appears in a request alongside the 1M window.